When automated review spots possible misuse in traffic from an end customer of an Enterprise Frontier Safeguards (EFS) platform on Amazon Bedrock, a file listing the flagged transcripts lands in the bucket under `review-cases/`. That file is the Safety Case. Files are the sole delivery method on Bedrock, which is one of the points where Bedrock differs from EFS on Claude Platform.